**Four mistaken beliefs about testing preserved thinking by replay**

On Claude API models with preserved thinking, such as Claude Fable 5.2 and Claude Mythos 5.2, a replayed `thinking` block must match the `system` prompt, `tools` and messages that produced it. Teams test this by resending captured requests with `drop_block_probe.py`, and these beliefs spoil the result.

**"A replay is inert, because the tool results are already recorded."** This is true only of the application's own tools, which do not run again. Web search, code execution and MCP connectors are server-side tools, and they execute anew on the API side if the model calls them. Each resent `/v1/messages` request is also billed.

**"Deleting the tools from the capture is the safe fix."** The tool set belongs to the compared prefix. Remove one tool and every request becomes a `tool_set_changed` break that the test itself created. Leave the tools in place and set `tool_choice` to `none`. That parameter lies outside the comparison, and it stops calls to server-side tools and harness tools alike. The probe does this on every request that declares tools.

**"Any working API key will do."** The key must come from the organization that made the capture, ideally a dedicated key or workspace there. With another organization's key the capture is not diagnosed, and the run says nothing about the harness.

**"A higher exit code means a worse result."** The probe's codes are labels with no severity order: 0 for no break, 1 when a conversation was inconclusive, and 2 when one or more conversations broke. CI should fail on anything other than zero. The companion diff script, `prefix_diff.py`, uses 1 differently and returns it for any mismatch or chain break.